**Optional fields of `McpServerStatus`**

`McpServerStatus`, the per-server entry returned by `get_mcp_status()` in the Python Agent SDK, has five optional fields besides `name` and `status`. `serverInfo` gives the server's name and version as `{"name": str, "version": str}`. `error` holds the error message if the server failed to connect. `config` is an `McpServerStatusConfig`, `scope` is the configuration scope, and `tools` lists the server's tools, each with `name` and `annotations` fields.

```python
serverInfo: NotRequired[McpServerInfo]
error: NotRequired[str]
config: NotRequired[McpServerStatusConfig]
scope: NotRequired[str]
tools: NotRequired[list[McpToolInfo]]
```